Paying 75 cents extra per million tokens up front, then $0.30 per million on each later read, describes one pricing pattern on Claude Sonnet 4.6. The up-front charge is $3.75 / MTok, compared with $3 / MTok for regular input, and it is the rate for a 5-minute write in prompt caching. Choosing the 1-hour write instead raises the write charge to $6 / MTok, double the base input rate, while the cache read price stays $0.30 / MTok.